**Reporting an organization's token usage through the Claude API**

An administrator who wants to see how many tokens an organization consumed during a period, split by dimensions such as model or workspace, needs either an Admin API key or an API key carrying the `read:analytics` scope. The report counts usage whether or not a seat user is behind it. The Claude API endpoint that produces it is Get Token Usage By Dimension, at `GET /v1/organizations/analytics/usage`. It is still in beta, and a request from an organization with HIPAA readiness enabled fails with a 400 error.